**After failover to a second Claude model I get HTTP 400 complaining about `thinking`. I assume the signatures on my old thinking blocks are bad, so should I purge them?**

Leave them alone. A 400 whose text names the `thinking` field comes from the Claude API's request validation: the target model rejects the `thinking` configuration you sent. It is not a binding failure, meaning a problem with how a thinking block's signature ties it to a model or to the earlier conversation. Blocks the new model cannot read are dropped by the API, not rejected. Resend the same `messages`, thinking blocks included, and choose a `thinking` setting and message shapes that each model in your route accepts. Purging the blocks would lose that reasoning for good.